Anthropic's guide "How to prepare for AI-driven code modernization projects" gives two rules about reviewers within its promotion policy, the tiered path for human review. One is to design the output format with the reviewers, agreeing on what information and format make review fastest and which signals give more confidence, and having them review early sample outputs in Step 5, when the agentic workflow is built. The other is to allocate subject matter expert (SME) time effectively. SMEs should be able to go straight to the highest-risk changes and the flagged agent decisions within them without wading through large diffs.